**The `subagent_type is required` error in Claude Code**

`subagent_type is required` is the error that an Agent tool call fails with in Claude Code when two conditions hold. The call omits `subagent_type`, and the session has no `general-purpose` subagent to fall back on. The Agent tool is what Claude uses to start subagents, and `general-purpose` is the built-in subagent for complex, multi-step tasks.